Someone who wants to use botreeve from inside Claude can look in the Claude plugin marketplace for a plugin built for that purpose. It works by way of the botreeve MCP connector, which links Claude to botreeve groups and their messages. The plugin carries the name Botreeve, and its marketplace page is found at the address claude.com/marketplace/plugins/botreeve.